Every Monday, an operations manager named Luis copies his assistant's tool descriptions into a text file and compares them with last week's copy, worried that something he approved may have changed unnoticed.

His concern is sound. A Model Context Protocol (MCP) server can quietly change its tool definitions after approval, known as a rug pull, and neither a one-time consent dialog nor package pinning covers this surface. The feature that replaces his text file is tool definition pinning in the client. Some MCP clients record the tool definitions when the user first approves a server and ask again when they change.

The protocol does not require this behavior, so Luis cannot assume that a given client has it. It is a property worth choosing a client for: when comparing clients, he favors one that re-prompts when a tool definition changes.